A product counsel has a short gap between meetings and wants his new regulatory monitor usable today. A long questionnaire will have to wait.

The cold-start-interview skill of the `regulatory-legal` plugin, in Anthropic's claude-for-legal repository, branches on a choice he makes at the outset: quick start or full setup. On the quick start path, the skill tells Claude to ask only Part 0, which covers role, practice setting and integrations, plus watchlist scope, meaning which regulators to follow. Claude then writes the config with `[DEFAULT]` markers on everything else. The closing message says the commands can be used right away and that sensible defaults were used for materiality threshold, digest cadence and policy library structure.

If he picks the full setup path instead, Claude runs the whole interview flow.